**Which request parameters are marked as removed?**

"Removed in API version `2026-10-21`" is a status on Anthropic's list of deprecated Claude API parameters, and three names carry it: `temperature`, `top_p` and `top_k`. Learning the rule for one means knowing it for all. Each triggers a 400 error under that version. Under older versions, each triggers the same error when given a non-default value on Claude Mythos Preview or on Claude 4.7 and later models. For each, the advice is identical too: leave it out and rely on prompting to steer the model.